Holding an agent's work to a written standard in Claude Managed Agents begins with a rubric, in which the developer sets out what success looks like. The checking falls to a grader that is separate from the agent and has a context window of its own. After comparing the output with the rubric, the grader states what must change and the agent tries again. Anthropic named this feature outcomes and released it in public beta on May 6, 2026.